**How to set up the Slack Managed Agents quickstart with Claude guiding the steps**

The goal of the Slack × Claude Managed Agents quickstart is a Claude Managed Agent (an agent that Anthropic runs, with server-side sessions) that answers in-thread when someone `@mention`s it in Slack. The project lives in `managed-agents/slack` in the anthropics/claude-quickstarts repository on GitHub.

**1. Collect the prerequisites.**

- Bun.
- The `ant` CLI, version 2.0 or later, installed with `brew install anthropics/tap/ant`.
- A public HTTPS tunnel such as ngrok.
- Anthropic auth, either by running `ant auth login` once or with an API key from platform.claude.com.

The project also requires `@anthropic-ai/sdk` ≥ 1.0.0.

**2. Install and start the walkthrough.**

```bash
cd managed-agents/slack
bun install
claude "walk me through setting this up"
```

The last command reads the project's `skill.md` file and drives the rest of the setup. According to the quickstart's README, the walkthrough covers the Slack app, the agent and webhook, the env vars and `bun run dev`, in the order that works.

**3. Respect the order.**

The sequence is not interchangeable. Slack verifies the Request URL the moment it is saved, so the server has to be up before that URL is saved in Slack.

Once setup is finished, an `@mention` of the agent in Slack gets its reply in the thread.